**Q: How are Opus Growth's tools organized by platform? I'd like the exact names.**

Many of the tools on the Claude marketplace listing for Opus Growth follow a platform-plus-action pattern, with create, edit and read versions. Five full sets are among those listed:

- `ai_server_create`, `ai_server_edit`, `ai_server_read`
- `apple_ads_create`, `apple_ads_edit`, `apple_ads_read`
- `business_profile_create`, `business_profile_edit`, `business_profile_read`
- `chatgpt_ads_create`, `chatgpt_ads_edit`, `chatgpt_ads_read`
- `google_ads_create`, `google_ads_edit`, `google_ads_read`

The list also includes `google_analytics_create` and `google_analytics_read` for Google Analytics, and `linkedin_ads_create` and `linkedin_ads_edit` for LinkedIn Ads. The `ai_server_` prefix refers to AI Server, Opus Growth's own website hosting.